**Sequential tool calls: a common Claude pattern**

Sequential tool calling means that Claude issues one tool call, waits for its result, and only then issues the next call in a follow-up message. The Claude Academy course "Claude with Google Cloud's Vertex AI" reports that Claude often does this even when the operations are independent, and it names no specific model version. Its example is a request to set two reminders for the same date. In theory one response could contain both tool calls, but separate responses are common. The cost is back-and-forth communication that was not needed.